**Questions to put to your inference provider before adding a model**

A `models.settings` entry tells a self-hosted Claude Managed Agents server what a model accepts. Collect these answers before writing the entry for a new model.

**Does it accept `speed: "fast"`?** The answer becomes `fast_supported`. An added model must have this field, except when its ID is a known model's ID plus a hyphen and further text.

**What is its output limit?** `max_tokens` is set on every model call and must not go above that limit. An added model gets `64000` by default, with the same exception for hyphen-extended known IDs. A model whose output limit is below its default needs an explicit value.

**Will you accept a message with the `system` role on it?** Get a confirmed yes before writing `system_message_supported: true`, which lets sessions on the model take `system.message` events. A refusal breaks all later turns of any session that received one, and setting `false` later doesn't bring those sessions back.

**Which effort levels does it take?** If it takes any, write `effort_supported: true`. List them in `effort_levels`, using `low`, `medium`, `high`, `xhigh` or `max`, when the model has no built-in levels. Choose an `effort_default` from that list when it has no built-in default; sessions whose agent specifies no effort run at that level.

**Which thinking mode should be requested?** The `thinking` field takes `enabled` or `adaptive`. For `enabled`, also settle on a token count for `thinking_budget`, which the server sends with that mode.